**Briefing: the rules Claude Code follows when helping with Sentry autofix**

The Sentry autofix quickstart (`managed-agents/sentry-autofix` in `anthropics/claude-quickstarts`) ships a CLAUDE.md file with instructions for Claude Code, applied when a user asks to set the project up, get it working or debug it.

**API reference first.** Claude Code is told to invoke `/claude-api` before anything else, treat it as the source of truth for any Managed Agents SDK call it writes or edits, and not guess field names.

**The user chooses the project.** Claude Code lists the accessible organizations and projects with the Sentry plugin that `./start.sh` installs, and never picks one itself. When the plugin's `sentry` MCP server is unauthenticated, the user is asked to run `/mcp` and sign in.

**Two grants, explained before the second sign-in.** The plugin's credential serves the setup conversation. The grant that `npm run sentry-login` saves to the vault serves sessions that webhooks start. Claude Code must never inspect or copy its own credential storage, and must never place a Sentry API token in `.env`, a shell variable or the agent prompt.

**No reflexive `--force`.** If `ant apply` prints `refusing to apply`, the user sees the reason first. Because `claude-lock.json` records the organization and workspace, applying under another profile is refused instead of quietly creating copies, so `ant auth status` is checked beforehand.

**No retry loop on SSO.** A validation status of `invalid`, an `mcp_authentication_failed_error` on the first fix, or 403s inside tool results show that the organization rejects the user-bound MCP OAuth token, through SSO enforcement or a similar policy. The org-issued token that would work requires `Authorization: Sentry-Bearer`, while the vault sends only `Bearer`. Claude Code is told not to repeat `npm run sentry-login` and to point the user to "Known limitations" in the README.